The `examples/mdm` directory of the anthropics/claude-code GitHub repository contains example templates for deploying Claude Code managed settings. MDM stands for mobile device management, the tooling that administrators use to push configuration to many machines. The templates cover four deployment routes: Jamf, Iru (Kandji), Intune, and Group Policy. Its README, titled "MDM Deployment Examples", presents them as starting points and tells administrators to adjust them to fit their needs. They are community-maintained and may be unsupported or incorrect.